**Q: My understanding is that passing `multi_file_format=zip` when downloading an Artifact version from Anthropic's Compliance API always gets me a ZIP. Correct?**

Not always. On the Download Code Artifact Version Content endpoint, `GET /v1/compliance/apps/code/artifacts/{artifact_id}/versions/{version_id}`, the ZIP behavior has two conditions. First, the version must have more than one file. Second, it must not be a version of a Claude Doc or a Claude Sheet, meaning an Artifact whose `artifact_type` is `claude_docs` or `claude_sheets`. When both conditions hold and you pass `multi_file_format=zip`, the version comes back as a ZIP archive of its files. Code that unpacks these downloads should therefore not assume every response is an archive.